**Refused requests go into a queue that we drain every half hour. Can the worker reuse the resumption token then, with our usual `fallbacks` setting?**

Both parts of that plan need to change. With Resumable Messages on the Claude API (beta, header `resumption-2026-10-08`), a refusal whose `stop_details.resumption.type` is `available_on_other_model` must be retried within 5 minutes, so a 30-minute queue is too slow.

Send the request again with three adjustments:

1. Put the token from `stop_details.resumption` into `resumption.token`.
2. Point `model` at a model that a fallback credit retry allows; you can't pick just any model.
3. Omit `fallbacks` from the request.

You also decide whether `messages` includes the turn's complete blocks, which determines whether the new model takes over or starts again.